Olumide, a hobbyist building a static site, watches a command fail in Claude Code with Bash sandboxing on, then succeed moments later. He never approved anything and wonders how it got past the sandbox's limits on folders and hosts.

This can be default behavior. Claude is allowed to ask to retry a command outside the sandbox, for example after it fails. Who answers that request depends on the setup. In the Manual permission mode, the user gets a prompt, and in a terminal the prompt's title contains the word **unsandboxed**. Three things can approve it silently instead: a matching allow rule, the classifier that reviews Claude's actions in auto mode, or `bypassPermissions` mode.

Olumide was in auto mode. To review these requests himself, he switches to the Manual permission mode and checks that none of his allow rules match the command.